The 3-statement-model skill in Anthropic's anthropics/financial-services repository states that templates linking the Income Statement, Balance Sheet and Cash Flow Statement typically project 5 years forward from the last historical year. It has Claude verify that historical columns, marked A, are clearly separated from projected columns, marked E. Claude also confirms that the columns use fiscal year notation, for example FY2024A and FY2025E.